**Q: Two things feel different after updating Claude Code: the resume list is longer, and Shift+Up no longer moves me between teammates. Am I imagining this?**

Both changes were real, and both came in Claude Code 2.1.47 on February 18, 2026. The resume picker, where you choose an earlier session to continue, went from an initial count of 10 sessions to 50, which was meant to make sessions faster to find. Teammate navigation was simplified in the same release. It previously used both Shift+Up and Shift+Down, and 2.1.47 reduced it to Shift+Down alone. The navigation wrapped, so you could keep pressing Shift+Down to cycle around to the teammate you wanted instead of stepping backward with Shift+Up.